Hannah is writing a validator for a gateway that checks how each backend server describes itself. Her first draft rejects replies that carry no guidance text and also rejects any unfamiliar key, so valid servers fail.

The object she is checking is `DiscoverResult`, the result of a `server/discover` request in Model Context Protocol (MCP) version 2026-07-28. Five fields are required, two are optional, and additional keys are allowed:

```ts
interface DiscoverResult {
  _meta?: ResultMetaObject;
  resultType: string;
  supportedVersions: string[];
  capabilities: ServerCapabilities;
  instructions?: string;
  ttlMs: number;
  cacheScope: "public" | "private";
  [key: string]: unknown;
}
```

Hannah makes `_meta` and `instructions` optional and lets unknown keys pass. She keeps `supportedVersions`, `capabilities`, `ttlMs` and `cacheScope` mandatory. `resultType` is required of servers on this version, but a client MUST treat it as `"complete"` when an earlier-version server omits it.